**Questions and answers about Sigma Computing's plugin for Claude**

*Which plugin in the Claude marketplace builds Sigma dashboards?*
The plugin is named Sigma. Its marketplace listing says that it builds finished Sigma dashboards from a conversation.

*Are dashboards the only thing it produces?*
No. Data apps are named alongside dashboards in the plugin's description, so the listing claims both kinds of output.

*Did Anthropic make the Sigma plugin?*
The listing credits a different company, with the line "Made by Sigma Computing". Anthropic's name shows up in the mark on the entry, which reads "Anthropic verified".

*What is the plugin connected to?*
By the listing's account, it is connected to the user's Sigma organization. The exact wording is "connected to your Sigma organization".

*How does a user get from an idea to a dashboard or app?*
A conversation is the starting point that the listing gives, and it describes the results as finished Sigma dashboards and data apps.

*Where can the entry be found?*
It sits among the plugins in the Claude marketplace on claude.com, at the address `https://claude.com/marketplace/plugins/sigma`.